An engineering manager is looking at an error curve after a long afternoon with two rollbacks and one redeploy. He cannot tell which action lines up with which dip, or when the errors fell below the level that triggers an alert.

The claude-tag-oncall plugin for Claude Tag addresses this in `references/charts.md`. A volume graph, the plot of the one metric an incident moved over time, has to mark the incident window with labelled vertical lines: one at onset and one at each mitigation or deploy. It also draws the threshold as a labelled line in the metric's own unit. That threshold is either the monitor's threshold or the target the team holds the signal to.

On the manager's chart, this gives four labelled vertical lines, for the onset, both rollbacks and the redeploy, plus the threshold line.